**I added up the cost of every thread in my Managed Agents session and it doesn't match the session total. Is one of them wrong?**

Neither figure is wrong, because the two aren't meant to add up exactly. When you retrieve a thread in Claude Managed Agents (beta), its own `usage` object includes `list_cost` (consumption at public list rates) and `active_seconds` (running time), priced for that thread. Two things separate the sum from the session's `list_cost`. Each thread's figures are rounded independently, and they leave out the session's running-time cost.

For anything tied to the spend cap, go by the session figure, since the budget is enforced against the session's list cost and not against a total of thread costs.